Before lunch, an accountant who scripts her own reports asked Claude Code for a ledger export from a remote server and then quit. Now she is back and wants the file without running the export twice.

The export is an MCP task, a long job that a Model Context Protocol (MCP) server runs itself (Claude Code v2.1.304 or later). She returns interactively to the session that has the task, using `claude --resume`, `claude --continue` or `/resume`. This applies to a session that isn't running in the background.

Once the server connects, Claude Code picks up following the task. If the export finished while she was away and the server still knows the task, Claude receives the result. She should leave the server's name and connection settings exactly as they were, so any planned renaming has to wait.